**WebFetch and hostnames without a dot**

WebFetch, the Claude Code tool that fetches a URL, refuses any URL whose hostname has no dot. That covers `http://localhost:3000` as well as bare intranet names like `http://wiki/`. The refusal happens before WebFetch makes any request, and the message is:

```text
WebFetch cannot fetch localhost or other hostnames without a dot. To reach a local server, use Bash with curl instead.
```